Given a choice between Mythos and Fable for an agent on Claude Platform on AWS that needs a task budget, only one family is listed. A task budget is the Messages API's beta, advisory token total for an agentic loop. AWS support includes no Mythos model. The other family is present there, and also on Microsoft Foundry (hosted on Anthropic), both Google Cloud offerings and the Claude API, though missing from Microsoft Foundry (hosted on Azure). Its supported members are Claude Fable 5, Claude Fable 5.1 and Claude Fable 5.2.